A pharmacy chain's store-locator assistant reaches Claude through Amazon Bedrock, and its developer asks whether a system instruction that expires after one reply is available there.

Turn-scoped system messages (a `role: "system"` message with `clear_at` set to `"next_user_message"`) are in beta. They require the `mid-conversation-system-clear-at-2026-08-21` beta header, and they cover the same models and platforms as other mid-conversation system messages.

The platforms are the Claude API, Amazon Bedrock, Claude Platform on AWS, Claude Models on Google Cloud (Anthropic managed and Google managed) and Microsoft Foundry. On Bedrock's `bedrock-runtime`, access is through InvokeModel only, not Converse.

The models are `claude-fable-5-2`, `claude-mythos-5-2`, `claude-fable-5-1`, `claude-mythos-5-1`, `claude-fable-5`, `claude-mythos-5`, `claude-opus-5-6`, `claude-opus-5-5`, `claude-opus-5`, `claude-sonnet-5-6`, `claude-sonnet-5-5`, `claude-haiku-5-5` and `claude-opus-4-8`.